**Q: Turned on Windows policy inheritance for Claude Code in HKLM. WSL still ignores what's in HKCU. Why?**

HKCU has to opt in separately. `wslInheritsWindowsSettings` is the managed setting that makes Claude Code on WSL read from the Windows policy chain, and setting it in an admin source such as HKLM turns that chain on. HKCU policy joins the chain on WSL only when HKCU also sets `wslInheritsWindowsSettings` to `true`.

So two things are needed: the admin source enables the chain, and HKCU carries the same key with the value `true`. The HKCU copy can't enable the chain alone, because Claude Code honors the key for that purpose only in HKLM or in a managed settings file or drop-in under `C:\Program Files\ClaudeCode\`.